# Code review: moving a thinking request to Claude Sonnet 5.5

A pull request changes the model ID in a Python service that uses the Anthropic Python SDK and extended thinking, the feature in which Claude reasons in `thinking` blocks before answering. The service prints Claude's reasoning next to the answer. The submitted call:

```python
response = client.messages.create(
    model="claude-sonnet-5-5",
    max_tokens=1000,
    thinking={"type": "enabled", "budget_tokens": 800},
    messages=messages,
)
```

**Comment 1 (blocking): the thinking form.** Claude Sonnet 5.5 does not accept `{"type": "enabled", "budget_tokens": N}`. Replace it with `{"type": "adaptive"}`, which lets the model decide how much to think per request.

**Comment 2: the replacement for the budget.** Depth of thinking on Claude Sonnet 5.5 is steered by an effort level in `output_config`. Pick from `"low"`, `"medium"`, `"high"`, `"xhigh"` or `"max"`. Without an explicit value you get `"high"`.

**Comment 3: `max_tokens`.** Thinking tokens are counted against `max_tokens` together with the answer, so leave headroom. The Claude Cookbook extended thinking examples for Claude Sonnet 5.5 use 16000.

**Comment 4: readable reasoning.** Since this service prints the reasoning, add `"display": "summarized"` so that the API sends back a summary of Claude's thinking. The default on Claude Sonnet 5.5, `"omitted"`, leaves the thinking text empty.

The revised version, which needs the package from `pip install anthropic`:

```python
import anthropic

client = anthropic.Anthropic()

response = client.messages.create(
    model="claude-sonnet-5-5",
    max_tokens=16000,
    thinking={"type": "adaptive", "display": "summarized"},
    output_config={"effort": "xhigh"},
    messages=messages,
)
```